**`types[]` in curl, `--type` in the CLI, and the SDK equivalents**

`types[]` is the curl form of the filter that restricts a Claude Managed Agents (beta) event listing to the event types you name. The CLI exposes the same filter as `--type`, singular. C# and Go call it `Types`, and Python calls it `types`, as in this request for an existing session's agent messages:

```python
events = client.beta.sessions.events.list(session.id, types=["agent.message"])
```

Only events whose type was named come back in the listing.